General-purpose speech tools have burned Jonas before: he says "OAuth" or "localhost" and gets nonsense that he must fix by hand. He keeps a list of corrections and doubts that talking to a coding assistant could save time.

Voice dictation in Claude Code, enabled with `/voice`, is tuned for coding vocabulary. Common development terms like `regex`, `OAuth`, `JSON`, and `localhost` are recognized correctly. Claude Code also adds the current project name and git branch name as recognition hints automatically, so Jonas has nothing to configure for those.

The tuning applies in both modes: hold mode, where he holds a key while speaking, and tap mode, where he taps to start and taps again to send. He needs a Claude.ai account and a local microphone to use either.